**How the value-creation command handles its company name**

The value-creation command in the private-equity plugin of Anthropic's anthropics/financial-services GitHub repository builds a post-acquisition value creation plan, and it gives Claude a two-way rule for identifying the company involved. When the user supplies a company name, Claude is told to use it. When no name is supplied, Claude is told to ask the user for details of the target company. The rule closes the command file:

```
If a company name is provided, use it. Otherwise ask the user for the target company details.
```